A developer building a cost dashboard for a meeting-notes product keeps some prompt content stored for an hour and some for five minutes. The dashboard shows one combined figure for newly stored tokens, and finance wants it broken out by duration.

The Claude API reports prompt caching writes that way already. The response `usage` object contains `cache_creation`, which splits writes into `ephemeral_5m_input_tokens` and `ephemeral_1h_input_tokens`:

```json
{
  "usage": {
    "input_tokens": 2048,
    "cache_read_input_tokens": 1800,
    "cache_creation_input_tokens": 248,
    "output_tokens": 503,
    "cache_creation": {
      "ephemeral_5m_input_tokens": 148,
      "ephemeral_1h_input_tokens": 100
    }
  }
}
```

In this response, 148 tokens went to the 5-minute cache and 100 to the 1-hour cache. The `cache_creation_input_tokens` field equals the sum of the values in `cache_creation`, so 148 + 100 = 248. The dashboard should chart the two parts and treat the total as their sum, not as a third amount.